Documents and files in a Claude project are logged under separate names by the Claude API's `GET /v1/compliance/activities`. Uploads appear as `claude_project_document_uploaded` or `claude_project_file_uploaded`, and deletions as `claude_project_document_deleted` or `claude_project_file_deleted`. A failed access attempt is `claude_project_document_access_failed` or `claude_project_file_access_failed`, while a failed delete request is `claude_project_document_deletion_failed` or `claude_project_file_deletion_failed`. Viewing a document yields `claude_project_document_viewed`, and replacing its content in place yields `claude_project_document_updated`.